Before launch, a reviewer asks the developer of a plant-care app whether the Claude settings need tuning. The app takes a description of a drooping fern and displays a watering and light recommendation, with nothing else on screen. Testers like the advice, and the bill is within plan.

The relevant setting is thinking, the step in which Claude works through a problem before answering. Its default behavior has two parts: Claude thinks when a request calls for it, and the response leaves out the text of that thinking. That default suits an app that shows only answers and is satisfied with their quality and cost, which describes this one, so nothing needs changing.

One exception to check: thinking is on by default in the Messages API, but where it is off by default, the `thinking` parameter has to be set to turn it on.